Melio is a plugin listed on the Claude marketplace at claude.com/marketplace/plugins/melio. It connects a user's Melio account to Claude. Its listing sums up the purpose in one line: "Access your financial data, review what’s due, and set up bills for secure payment in Melio." Once the connection is made, a user can ask Claude about the business's finances in plain language and take action in the Melio account from the conversation.